An overnight cleanup script at a real-estate listings company removes records for agents who cancelled. One call came back with a server error, the script tried again, and the second attempt said "not found." The on-call developer can't tell whether the agent's record is gone or something broke.

The record is gone. These calls are `DELETE /v1/user_profiles/{id}` requests against Claude Platform user profiles, the per-customer objects identified by a `uprof_` ID. When such a delete returns a server error, retrying is the right move. When that retry returns a `404`, the first delete went through despite the error, because the user profile endpoints answer `404` for an ID that has been deleted.

The script can therefore mark this sequence, a server error followed by a `404` on retry, as a completed deletion and stop alerting the on-call developer.